**Q: Deep mode in math-olympiad has "unlimited time", so a script can run as long as it needs, yes?**

No, the unlimited time applies to the agent, while each computation is capped. Anthropic's math-olympiad skill sets a 60-second computation limit in deep mode, the single-agent fallback that runs after the tight-budget workflow abstains. The skill's view is that a computation running longer than 60 seconds is probably unbounded, so the instruction is to kill it and work symbolically. Small-case enumeration has its own ceiling of n≤10. The allowed uses of Bash/Python are local and bounded: mod-k arithmetic, those small cases and symbolic identity checks.